The Claude Compliance API is an Anthropic interface that gives an organization's Primary Owners programmatic access to that organization's Claude usage data. Four kinds of data are exposed: activity events, chats, files and projects. Turning the API on is also done by Primary Owners. Anthropic explains both points, what the API exposes and how it is enabled, in its webinar "Securing & Governing Claude: The Compliance API and Security Integrations".